**Returning to the right session from a task tracker**

Dmitri keeps a personal task app in which each bug has a note reading "the Claude session about the login redirect." On his phone he has to scroll through his sessions to find the match. He would rather tap the note and land in the correct one.

The Claude mobile apps for iOS and Android can open an existing Claude Code session by its ID:

```
claude://code/{session-id}
```

Dmitri replaces `{session-id}` with the session's actual ID and stores the resulting link with the bug.

When the ID is unknown, the app shows the session list instead. So if a saved link drops him on the list, the ID is the thing to check. As with every `claude://` Code link, his account needs Claude Code access.